**I thought the lead-and-specialists setup in Claude Managed Agents was a coding thing. Would it work for turning a pile of documents into a table?**

It isn't limited to code. The same multiagent shape (beta), in which one coordinating lead delegates to dedicated agents, fits a pipeline of different specialists:

- A fast document extractor, for example on Claude Haiku 5.5, writes one JSON file per input document.
- A verifier checks each JSON file against its source document.
- The lead applies the corrections and writes the final table to `/mnt/session/outputs/`.

The stages hand off work through files, since all agents in the session share the container's filesystem. They do not share conversations, so the lead should state the input and output paths in every task it gives the extractor and the verifier.